**"Mostly, but..." as an answer to an eval input review**

"Mostly, but..." is not yet approval of a Claude app eval's inputs. It means the named problem gets fixed and the set is shown to the app's owner again before work proceeds. The owner is confirming three things: the inputs represent what the app really sees, no obvious cases are missing, and no irrelevant ones are included. That sign-off is what makes the final score trusted, and an eval built without it can be run but ends up ignored.